Cache breakpoints in Claude prompt caching are the `cache_control` markers that a developer places on content blocks to end a reusable prompt prefix. A breakpoint carries no charge of its own. Billing covers three things: cache writes when new content enters the cache, cache reads when cached content is used, and regular input tokens for anything uncached. Adding further breakpoints leaves the cost unchanged, since the amount depends on what is actually cached and read. Their job is to control which sections of the prompt can be cached independently.